The `"allow"` branch is the shortest working path in a Claude Managed Agents custom tool loop. For an `agent.custom_tool_use` event whose `evaluated_permission` is `"allow"`, the client passes `event.name` and `event.input` to its tool and sends back one `user.custom_tool_result`, with the output as a text block. In this TypeScript SDK code, `callTool(name, input)` is a function that you write:

```typescript
case "allow": {
  await client.beta.sessions.events.send(session.id, {
    events: [{
      type: "user.custom_tool_result",
      custom_tool_use_id: event.id,
      content: [{ type: "text", text: await callTool(event.name, event.input) }],
    }],
  });
  break;
}
```